Informatica Intelligent Data Management Cloud is the product behind one of the plugin listings in the Claude marketplace, at claude.com/marketplace/plugins. The listing's description is a single line: "Governed catalog discovery for Informatica Intelligent Data Management Cloud." It sits on a page that presents plugins as a way to bring existing tools into every Claude conversation.